**Q: We went with a client secret rather than a signed JWT for signing in with Claude. Do I add it next to the assertion fields, or put it in a header?**

Neither. Send the secret in the request body as `client_secret`, and leave out `client_assertion_type` and `client_assertion`. Those two fields are for the signed-JWT method, and `client_secret` takes their place.

A header-based approach with HTTP Basic authentication isn't supported, so check that your OAuth client places the secret in the body. This applies to confidential clients, and the secret should stay on your back end. Because signing in with Claude is a Beta Service, these parameters can change during the beta.